The zoom-video-sdk-flutter skill, part of the partner-built Zoom plugin in anthropics/knowledge-work-plugins, is marked `user-invocable: false` in its front matter, the metadata block at the top of its SKILL.md file. The same block lists six trigger phrases, one of which is the package name `flutter_zoom_videosdk`:

```yaml
user-invocable: false
triggers:
  - video sdk flutter
  - zoom flutter video sdk
  - flutter video session
  - flutter_zoom_videosdk
  - zoom custom video flutter
  - flutter live transcription zoom
```